Olumide has a prompt that generates his evaluation dataset: a list of tasks for Claude, some needing Python, some JSON, and some a regular expression. Each entry holds only a task description, so when an answer comes back, his script cannot tell which syntax check to apply.

Code-based grading, which checks output format and syntax with a separate validator per format, needs the dataset to state the expected output format for every task. Each test case carries a `format` field:

```json
{
    "task": "Description of task",
    "format": "python"
}
```

The value is "json", "python", or "regex", depending on the output expected from that particular task. Because Olumide's dataset is generated by a prompt, the fix belongs there: he updates the dataset generation prompt so that every test case it produces includes the `format` field next to `task`.